On a call, a developer at a wedding venue group reads out a long identifier from his terminal while the admin follows along in claude.ai. Halfway through, the characters stop agreeing.

They are switching a Claude Enterprise MCP tunnel, which carries the event-booking tools, to a certificate authority (CA) that setup added after the stored one was lost. At this step the developer prints the install's CA fingerprint, and an Owner (Owner or Primary Owner) compares it with the added CA under **Certificates** on the tunnel's page. A mismatch changes the plan in two ways. No certificate is revoked, and the repair becomes replacing the CA that setup created. Holding off on revocation protects service, because requests fail immediately on any install that still uses a revoked CA. For a research preview tunnel, these instructions apply only on release 3.0.0 or later.